**I switched my Claude Managed Agents environment to `self_hosted`, so web searches now go out through my own network, right?**

They don't. `web_search` and `web_fetch` are the exception to self-hosting: both tools execute on Anthropic's servers whether the environment's `config.type` is `cloud` or `self_hosted`. Bash, file operations and code do move into your container under `self_hosted`, but the two web tools stay where they were, so their requests are not part of your sandbox's network egress.

You control them in the agent toolset. There you can turn the tools off, or limit which sites they reach with `allowed_domains` or `blocked_domains`.